**Q: I turned thinking off on Claude Haiku 5.5, and now my effort-changing system message fails with a 400 saying effort cannot change when thinking is disabled. I thought the two settings were independent?**

For per-message effort, the Claude API beta that changes effort through a system message, they are linked on some models. The error occurs in these cases:

* Claude Opus 5 and Claude Haiku 5.5 with `thinking: {"type": "disabled"}`
* Claude Sonnet 5.5 with `thinking: {"type": "between_tools"}`

You have two fixes if you want to vary effort. One is to leave out the `thinking` field, which is named `Thinking` in C# and Go. The other is to send:

```json
"thinking": {"type": "adaptive"}
```